A figure of 3+ days per contract review cycle, a named group (in-house legal teams at mid-market companies), and a stated cause (redlines handled across email threads instead of one version-controlled document) together make a claim that a founder can test. The vague complaint "Contract review takes too long" cannot be meaningfully tested. This pairing is an illustrative example of sharpening a problem statement with Claude, and it appears in the Idea stage chapter of "The Founder's Playbook: Building an AI-Native Startup" by Anthropic.